Update Google-Managed Project Data Controls belongs to the Providers group of beta organization endpoints in the Claude API. It can turn a control on or off for a Google Cloud project, and it can change the key or bucket that is set for a region. Any control or region that the request leaves out keeps its current state. The endpoint uses POST, with the project's number filling the `{project_number}` segment:

```
POST /v1/organizations/providers/google/projects/{project_number}/data_controls
```